# Troubleshooting: "Claude Cowork Feels Just Like Chat"

**Symptom.** You have started using Claude Cowork, the delegation mode in the Claude desktop app, and it seems to offer little beyond Chat, the app's conversational mode.

**Likely cause.** You may be carrying over a Chat habit. Most people's first instinct is to type a question, see what comes back, send a follow-up and repeat. Nothing is broken, since that approach works in Cowork too. It leaves out the part where Cowork offers the most, which is work you would normally carry out yourself.

**Why the habit limits the result.** Chat is turn-by-turn and made for bounded exchanges. It can reach your tools, but joining the steps is left to you. Cowork sustains a whole piece of work: it pulls from many tools at once, follows a multi-step plan and hands back the finished output. Attaching files to a Chat conversation can't fully match that.

**Fix.** Look for a recent task whose value was in the doing and not only in the thinking. Good signs are that:

- it spanned multiple tools,
- it ended in a deliverable you assembled by hand, or
- it comes around every week.

Give Cowork that task in place of a question about it.

**When no fix is needed.** If you want to brainstorm, ask questions, draft and refine, think through a problem or bounce ideas off Claude, use Chat. Cowork adds to Chat and was never meant to replace it.